Marta, the Owner of a logistics company's claude.ai organization, wants the team's plugins to update whenever her engineers push to GitLab. Her access token has only the `read_api` scope, which can sync the repository but can't create webhooks.

Organization sync, which distributes plugins from a Git repository through **Organization settings**, still supports automatic sync with such a token. When the token can't create the webhook, Claude shows **Finish webhook setup in GitLab** with a webhook URL and a token. Marta adds both to her GitLab project under **Settings > Webhooks**, and automatic sync starts after the webhook is added there.

Claude displays the webhook token only once, so she has to copy it into GitLab before closing the dialog. The GitLab configuration that holds her access token is in public beta.